**I'm new to this space. What problems did ChatAndBuild say kept ordinary people out of AI development before it used Claude?**

Anthropic's ChatAndBuild case study names three barriers. First, traditional platforms demanded extensive coding knowledge, which limited AI creation to technical specialists. Second, people who didn't speak English ran into inconsistent language support. Third, users who had invested time building AI expertise lost all of it when they switched platforms; the case study describes them as trapped in a rental economy, with no ownership of their digital intelligence. ChatAndBuild is a no-code platform for building AI applications in natural language.